# How to Migrate Beta Plugin Code to Anthropic Java SDK 3.22.0

Anthropic Java SDK 3.22.0 (2026-12-14) added support for plugins and plugin marketplaces outside beta. Code written against the beta plugin methods needs the following updates.

1. **Expect the beta header to be gone.** The beta plugins methods and commands stopped sending `ce-plugins-2026-09-01`, because the API no longer needs it.

2. **Rename `set` to `update`.** The beta method and the CLI command that write a plugin's installation setting were renamed from `set` to `update`, matching their name outside beta.

3. **Fix error type references.** Error and details types for `plugin_name_taken`, `registration_pending`, `scan_failed`, `scan_pending`, `skill_name_taken` and `unsupported_charset` lost the Beta prefix and left the beta namespace.

4. **Adopt the shared types.** Plugin types that used to be nested under each use became shared named types. Remove any handling of `organization_member` on an installation setting's target, since that variant was dropped.

5. **Correct the spellings.** Names for the `gitlab` marketplace source and the `cli` component type changed to follow each language's spelling of GitLab and CLI. Names with the word sha changed to follow each language's spelling of SHA. This affects `commit_sha` and `last_sync_read_sha` on plugin marketplaces, plus `sha` on the beta Managed Agents commit checkout, which lies outside the plugin code and deserves its own search.

6. **Search for old scan reasons.** `content_scan.reason` became an enum, and its values moved from kebab-case (hyphens) to snake_case (underscores): `credential-exposure` became `credential_exposure`. A comparison against an old string simply stops matching and produces no error, so look for these strings by hand.